The `oncall-handoff` report template in Anthropic's claude-tag-oncall plugin opens with a header that gives the rotation, the start and end of the reporting window with its timezone, and the names of the outgoing and incoming oncall. The marker "partial, as of HH:MM TZ" is added only if the window isn't over. A "Start here" line comes next. It holds the single most important item for the incoming oncall, together with its next step and the thread link, and the template limits it to "One item, never a list."